What remains once the replacement install on an MCP tunnel in Claude Enterprise has passed the tool call test? Added hosts move over to it first. The old install is taken down next, if it wasn't removed early. After that, hosts removed earlier in the procedure are added back. Helm users can finish by raising `gateway.replicaCount` on the replacement, which is optional. This sequence is the removal phase that completes a certificate option change.